**Verifying an Entra ID SSO/SCIM email fix for Claude**

Verification of the fix starts in the provisioning log: take a sample of provisioned people and confirm that their emails match the format SSO sends. Next, ask an affected person to clear browser cookies for claude.ai and log in via SSO. Success means landing directly in the organization's workspace. If emails are updated and the person still can't log in, look for rogue free orgs or ghost accounts (seats provisioned with the wrong email). These checks apply to Enterprise plans and Console organizations using SCIM provisioning with Microsoft Entra ID.